Engineers at Hana's startup keep losing hours to first-round interviews with candidates who turn out not to be ready. As the company's only recruiter, she wants a way to screen at volume so that the people who reach her engineers are more likely to pass.

Anthropic's November 2025 article "Building AI agents for startups" describes a company working on this problem. Micro1, a talent sourcing platform, conducted 3,000+ AI-powered interviews daily using Claude. According to Anthropic, this reduced recruitment costs by 85% compared to traditional methods, and Micro1 achieved 5x higher pass rates when AI-screened candidates reached human interviews. The screening came first and human interviews followed, which matches what Hana is after. The article lists Micro1 under scaling operations, among startups putting agents to work on challenges that once required dedicated staff.